**Where a change to Claude's Slack setup is recorded**

An administrator reviewing how Claude is configured in Slack may want to know that a change took place, beyond seeing the current value. Changes to Claude Tag, the product that lets people mention Claude in Slack channels, record events. This is relevant to Claude Enterprise organizations that manage Claude Tag through the Claude Tag API, which is in beta. The place those events are recorded is the Activity Feed.